Bringing your own CA (certificate authority) or your own server certificate to an MCP tunnel in Claude Enterprise can call for a preliminary step. It applies if the tunnel already has the credential that the stack's setup component uses to add a CA, known as the setup token. In that case, revoke the setup token, check which CAs the tunnel has, and only then continue with the certificate setup.